**Self-check: the Anthropic TypeScript SDK in a web browser**

**1. Does the SDK run in a browser without extra configuration?**
No. Browser support is off by default, which prevents API credentials from being exposed. It turns on when the client option `dangerouslyAllowBrowser` is `true`.

**2. True or false: a page that only employees use may hold a Claude API key.**
False. The advice to call the Claude API from your own back end covers internal tools too. Whoever can load the page can copy a credential out of its code and then do anything that the credential permits, not just what the page was built to do.

**3. When is enabling browser support reasonable?**
When you are developing or debugging in a browser on your own computer. Prepare the credential for that purpose: create a Developer API key scoped to a single workspace, make sure that the workspace contains no production data, and give the key a short expiration at the time you create it.

**4. The option is `true`, yet a browser request returns 401. Must the key be wrong?**
Not necessarily. The option lifts the SDK's own default, but certain organization and workspace settings continue to reject browser requests with a 401 error. Zero data retention (ZDR) is one such setting.

**5. Where does the call belong in a shipped product?**
On the server. The page sends its request to your back end, and the back end creates the client with a key that the browser never receives:

```typescript
const client = new Anthropic({
  apiKey: process.env["ANTHROPIC_API_KEY"] // the default; can be omitted
});
```